# How to add your MCP server to Claude and run the first checks

These steps take a running MCP server with a public URL and confirm that it works in Claude as a custom connector, which is a connector added by URL instead of installed from the directory.

**1. Add the connector.** Start from the Connectors directory at https://claude.ai/customize/connectors. On Team and Enterprise plans, an Owner adds the custom connector for the whole organization. If you can't add one yourself, ask an Owner to do it.

**2. Check the connection.** Open your connectors at https://claude.ai/customize/connectors/yours and find the new entry. A **Connect** or **Reconnect** label on it tells you that sign-in didn't finish.

**3. Check the tool list.** On the connector's page, look under **Tool permissions**. Each tool that your server advertises should appear with the name and description you wrote. Compare them carefully, since Claude reads those names and descriptions when deciding to call a tool.

**4. Make a real call.** In a chat, switch the connector on from **+ > Connectors**. Ask for something that needs one of your tools, and approve the call when Claude asks for permission.

**5. Verify both ends of the call.** On your server, confirm that the request arrived and carried the arguments you expected. Back in Claude, read the result and judge whether it reads well.

For a server with an order-lookup tool, step 4 could be a request for the status of one particular order. Step 5 then means finding that order's identifier in the request your server received and reading the status that appears in the chat.